A startup founder wants to know who in a company can build a first working version of an AI feature, and at what point engineers take over. At J.Crew, the two stages were handled by different groups. The product team built a working prototype of Style Advisor, the brand's AI stylist on JCrew.com, using Claude Opus 5.5 in Claude Code. J.Crew's engineers then took that prototype to production, and Style Advisor launched on November 12, 2026. So the prototype came from the product side, with Claude Opus 5.5 as the model and Claude Code as the tool, and the move to a live customer product was the engineers' work.